# Briefing: adding terms under section 7 of the GNU GPL v3.0

**Document.** The GNU General Public License v3.0 appears in full in THIRD_PARTY_NOTICES.md in the anthropics/skills GitHub repository, where it covers FFmpeg 7.0.2. Section 7 is titled "Additional Terms".

**Additional permissions.** These terms supplement the License by making exceptions from one or more of its conditions. Permissions applicable to the entire Program are treated as though included in the License, to the extent valid under applicable law. Where they apply to only part of the Program, that part may be used separately under them, while the entire Program stays governed by the License without regard to them.

**Who can change them.** Anyone conveying a copy of a covered work may remove additional permissions from that copy or any part of it. A person may also place permissions on material they added, if they have or can give appropriate copyright permission for it.

**Six permitted supplements.** For material added to a covered work, and if its copyright holders authorize it, terms may:

- (a) disclaim warranty or limit liability differently from sections 15 and 16;
- (b) require preservation of specified reasonable legal notices or author attributions;
- (c) prohibit misrepresentation of origin, or require modified versions to be marked in reasonable ways as different;
- (d) limit publicity use of licensors' or authors' names;
- (e) decline to grant trademark rights for some trade names, trademarks or service marks;
- (f) require indemnification of licensors and authors by anyone who conveys the material with contractual assumptions of liability to the recipient.

**Notice duty.** Whoever adds terms must place, in the relevant source files, a statement of the additional terms applying to those files or a notice saying where to find them. The duty holds for permissive and non-permissive terms alike, whether written as a separate license or stated as exceptions.